Fifteen minutes a day is the recommended length of a standup held while a month-end close is under way. The team uses that time to go through the open tasks on the status board and flag late ones, surface whatever is blocking completion, adjust ownership or escalate blockers, and judge how any at-risk tasks affect the overall close timeline. This four-step meeting is a recommendation of the close-management skill in Anthropic's finance plugin, which calls it the Daily Close Status Meeting.